**Q: My results are sitting on a server that Claude Science reaches over SSH, and a few of the files are huge. How do I get things back and forth?**

Ask Claude to move them. With Claude desktop app version 19.9903 or later, Claude can do three things for a machine connected over SSH:

* Export an analysis.
* Copy files between the machine and the chat, in either direction.
* Copy large files from the machine into a folder that you've added from your own computer.

The last option is the one for your big result files, so add a folder from your computer first. All three depend on version 19.9903 or later, so update the app if yours is older. Keep your computer awake and the app open while Claude works.